A lab tool has Claude launch simulations that run for several minutes. Sometimes Claude says "The simulation is running, I'll report back" and the program exits, so the numbers never reach the user. The loop quits whenever a response contains no tool call.

The program uses async tools on the Claude Messages API, answering the slow call with a `running` result and sending the outcome later. Claude has two ways to wait for that outcome. It can call the `wait` tool, which the application declares in `tools` and answers itself, or it can end its turn with a `stop_reason` of `end_turn`. The loop has to handle both. After an `end_turn` response with a call still running, it keeps going: it waits until a result is ready, then sends that late result in a new `user` message. There is no wait call to answer in that case.